Before approving a trial of an AI office agent, a security engineer asks a practical question: can he see how it is being used, and which tools it runs, in the monitoring system his company already operates?

Claude Cowork has OpenTelemetry support for this. According to Anthropic's Claude Cowork deployment guide, it lets admins export usage and tool activity to Datadog, Splunk, or whatever backend the organization runs. An engineer whose company uses neither of the two named products can still have the data sent to its own backend.

The guide raises this in the context of the security review that it advises running before a pilot. Claude Cowork reads local files and connects to enterprise systems, so security teams will want to understand the auditability options along with the data boundaries and the connector permission model.